A shell script that makes some streamed and some ordinary calls to Claude can reuse the same URL and header lines for all of them. The shared headers declare a JSON content type, pass the API key from the environment and set the version value `2026-10-21`, while the body travels in cURL's `-d` option. The destination is the Claude Messages API endpoint, shown here with a streaming body:

```bash
curl https://api.anthropic.com/v1/messages \
  -H "Content-Type: application/json" \
  -H "x-api-key: $ANTHROPIC_API_KEY" \
  -H "anthropic-version: 2026-10-21" \
  -d '{"model":"claude-opus-5-6","max_tokens":64000,"stream":true,"messages":[{"role":"user","content":"Write a limerick"}]}'
```